A background job at a car rental company has just renewed a branch manager's Slack tokens. The old values are still saved where the fleet agent's login is kept, and the developer wants the fresh ones there.

Claude Managed Agents rotates a vault credential, a stored login for an MCP server, through an update. In the Ruby SDK the call is `client.beta.vaults.credentials.update`, with the credential's ID first and the vault's ID as `vault_id:`.

```ruby
client.beta.vaults.credentials.update(
  credential.id,
  vault_id: vault.id,
  auth: {
    type: "mcp_oauth",
    access_token: "xoxp-new-...",
    expires_at: "2026-05-15T00:00:00Z",
    refresh: {refresh_token: "xoxe-1-new-..."}
  }
)
```

The `auth` hash repeats `type: "mcp_oauth"` and carries three new values. `access_token` is the renewed token, and `expires_at` moves later, here to `"2026-05-15T00:00:00Z"` from the `"2026-04-15T00:00:00Z"` set at creation. The new refresh token goes inside the nested `refresh` hash as `refresh_token`.